**How to work on existing Whimsical content from a Claude conversation**

The Whimsical plugin for Claude can operate on boards and docs that are already in your Whimsical workspace. These steps follow the abilities that its Claude marketplace listing describes.

1. **Connect your account.** The listing on claude.com has an "Add to Claude" link, and the plugin is used by connecting your Whimsical account. A free account is supported.

2. **Find and read the material.** You can search your workspace and read existing boards and docs without leaving your conversation with Claude.

3. **Make changes.** Edits are requested in the same conversation. The plugin also has six tools with "resource" in their names: `get_resources`, `create_resource`, `copy_resource`, `move_resource`, `update_resource` and `delete_resource`.

4. **Respond to comments.** Answering comments is the last of the four activities that the listing says can be done from the conversation, after searching, reading and making changes. The plugin's two comment tools are `get_comments` and `edit_comment`.

5. **Continue in Whimsical.** Whatever you create with the plugin is saved in your Whimsical workspace. You and your team can keep editing and collaborating on it there.

As an illustration, suppose that a teammate has left a comment on one of your boards. You could ask Claude to search for the board, read it, make the change that the comment asks for and respond to the comment, all in one conversation.